A multiplayer game studio deploys its chat-moderation service both to Kubernetes and to bare-metal hosts. The service fetches its identity token in code, and the developer needs the right local address for the identity agent in each place.

For Workload Identity Federation, a token provider is a function that gets a JWT-SVID (a short-lived identity JWT) from the Idira Secure Workload Access (SWA) Agent and hands it to the Anthropic SDK. The SPIFFE client library locates the agent through `SPIFFE_ENDPOINT_SOCKET`, and the path depends on the platform.

In Kubernetes, mount `/tmp/swa-agent/public` at the identical path in the application container with a `hostPath` volume, then set:

```bash
export SPIFFE_ENDPOINT_SOCKET="unix:///tmp/swa-agent/public/api.sock"
```

On VMs and bare metal, the value is different:

```bash
export SPIFFE_ENDPOINT_SOCKET="unix:///run/swa-agent/api.sock"
```

Limit which processes can reach the socket, since one that obtains the workload's JWT-SVID can call the Claude API as that workload.